**I'm writing an internal runbook for Claude for M365 issues and want to cite Microsoft's official definition of event 1002. I assume one exists, but I can't find it. Where is it?**

No such page exists. Microsoft has no official page that names event 1002. Anthropic's troubleshooting guidance for Claude for M365 reads event 1002 in the Windows Event Viewer Application log as a hang, meaning the Office app stopped responding, and it bases that reading on a Microsoft Q&A thread titled "Excel freeze: Application Hang error". That thread is a community answer, so label it that way in your runbook. Event 1000 is different: Microsoft Learn itself describes event 1000 at the Error level as the actual application crash.